**`credential_already_exists` when both credentials share a type**

`credential_already_exists` (`409`) can be resolved with an update if your credential should replace the existing one and has the same type. In the Claude Tag API (beta, Claude Enterprise organizations only), update the credential named in `error.details.credential_id` with your secret and settings, and send `null` for each optional field you don't use. Read it beforehand, as it might hold someone else's secret, which can't be restored. If the error came from updating a different credential, you can delete that one.